The Claude Code Action solutions guide gives its basic, progress-tracking and path-filtered PR review workflows the same job setup. Each runs on `ubuntu-latest`, declares three permissions, checks out the repository and then calls the action:

```yaml
runs-on: ubuntu-latest
permissions:
  contents: read
  pull-requests: write
  id-token: write
steps:
  - uses: actions/checkout@v6
    with:
      fetch-depth: 1

  - uses: anthropics/claude-code-action@v1
    with:
      anthropic_api_key: ${{ secrets.ANTHROPIC_API_KEY }}
```

Each example also supplies a `prompt` and `claude_args` under the action's `with:` block.